`.system(...)` on the `AgentUpdateParams` builder sets a new system prompt for an existing Claude Managed Agents agent in the Java SDK (beta). The builder also receives the agent's current version, and the built object is passed to `client.beta().agents().update(...)` along with the agent ID. Because a change to the agent creates a new version, the last line prints the version that resulted.

```java
var updatedAgent = client.beta().agents().update(agent.id(), AgentUpdateParams.builder()
    .version(agent.version())
    .system("You are a helpful coding agent. Always write tests.")
    .build());
System.out.println("New version: " + updatedAgent.version());
```